**`/btw` with no question in Claude Code**

Running `/btw` by itself, with no question after it, brings back the side question overlay in the Claude Code terminal after you have dismissed it:

```
/btw
```

The overlay reopens on your most recent exchange. Above the current answer, it shows your five newest earlier side questions as a dimmed list, together with a count of any that are older.